# Skills and connectors in Claude Science

Claude Science is a set of plugins inside Claude, and a plugin can bring two kinds of tools. A skill is a set of instructions that Claude loads when a task calls for them. A connector lets Claude use an outside service. The two reach a chat in different ways.

**Skills.** Often you don't need to pick one, because Claude can load a skill when your request matches it. If you would rather make the choice, type `/` in the message box and select the skill you want. The plugin named **Claude Science**, which belongs to the **Claude Science: Research and analysis** set, has skills that you use by asking for the work in ordinary words. A message such as "Use Claude Science to review the literature on this topic." is enough.

**Connectors.** Only some Claude Science plugins list connectors, and the connectors they list are these four:

- PubMed
- bioRxiv
- Clinical Trials, which is the connector for ClinicalTrials.gov
- ChEMBL

Those four are not necessarily the only connectors you will come across. While you are looking for papers, Claude may offer connectors that search papers in your own field.

A literature question can therefore involve both kinds of tools in one chat. Your request for a review calls on a skill from the **Claude Science** plugin, which supplies the instructions Claude follows. A connector such as PubMed or bioRxiv is what lets Claude use the outside service, and Claude may propose another paper-search connector suited to your field.